Can code that submits large asynchronous batches of messages to Claude also issue a deletion? Support for that came on December 19, 2024, a little over two months after batch processing opened in beta on October 8, 2024. On the December date, Anthropic extended the Claude API by adding a delete endpoint to the Message Batches API.